If a Claude application handles only specific types of tasks and depends on its exact inputs being known, it shows the typical limits of a fixed sequence of Claude calls. Such a design offers far less flexibility than an agent, where Claude chooses how to apply its tools, and it generally constrains the user's experience more. These are the trade-offs of the workflow pattern.